A video-game QA team already has a bug-triage agent that splits crash logs among helpers of its own. They now want a release-readiness agent to call it as one of several specialists.

Claude Managed Agents (beta) does not allow that nesting. The `multiagent` setting is what lets an agent hand work to other agents. An agent that has `multiagent` set, of either type, can't be placed in another agent's roster, the agents a coordinator delegates to. It also can't be listed in another agent's `workflows.predefined_agents`, the agents available to dynamic workflow runs.

The team keeps the structure flat. The release-readiness agent carries the `multiagent` block, and the specialists it rosters or lists are agents with no `multiagent` setting. For triage, that means a version of the agent without the block, which then runs with its own model, prompt and tools.